# Glossary for operators of Managed Agents workers

These terms apply to self-hosted sandboxes in Claude Managed Agents, a beta feature in which tool execution happens on infrastructure that you control.

**Self-hosted environment.** An environment of type `self_hosted`. It acts as a work queue, and Anthropic enqueues each session that targets it as a work item.

**Environment worker.** A process you run that claims a work item, downloads the agent's skills and the session's memory stores, executes each tool call locally, and posts the result back.

**Always-on worker.** One of the two ways to deploy a worker, in which the process is kept running to serve the queue.

**Webhook-triggered worker.** The other deployment option, in which workers are triggered from webhooks.

**One sandbox per session.** An arrangement where every session receives a sandbox of its own. The SDK poller, a spawn script, or the Helm chart on Kubernetes can launch those sandboxes.

**Custom tools.** Tools of your own that the worker serves. They can include tools from an MCP server that sits inside your network.

**MCP tunnel.** The mechanism that controls how Anthropic reaches MCP servers in your network. Tunnels are independent of self-hosting, and wrapping an MCP server as custom tools on the worker lets you skip the tunnel.

**Shared responsibility model.** The security model that governs self-hosted sandbox environments. Claude runs on Anthropic's side, where skills and memory stores are also stored, while the worker and the sandbox run on your infrastructure.